**When Claude opens a new thread for every task**

If a claude.ai project consists of one continuing conversation, with Claude coordinating related work and starting a separate thread whenever there is a task to do, that project belongs to the new projects experience. The other arrangement, a set of chats bundled under one project, is called a classic project. Claude Enterprise organizations meet both through the project endpoints of the Compliance API, where the `is_coordinated` field is `true` for the first arrangement and `false` for the second.